A freshly provisioned Linux build box sits in front of Tunde, an operations engineer at a fitness-coaching startup. A developer wants to compile a video bot on it, and Tunde needs to know which compilers and libraries to put on the machine first.

The Session Join Pattern guide for Linux, part of the partner-built Zoom plugin in Anthropic's knowledge-work-plugins repository, lists the system dependencies for the Zoom Video SDK as prerequisites. It refreshes the package lists with `sudo apt update` and then installs everything in one `sudo apt install -y` command:

```bash
sudo apt update
sudo apt install -y build-essential gcc cmake libglib2.0-dev liblzma-dev \
    libxcb-image0 libxcb-keysyms1 libxcb-xfixes0 libxcb-xkb1 libxcb-shape0 \
    libxcb-shm0 libxcb-randr0 libxcb-xtest0 libgbm1 libxtst6 libgl1 libnss3 \
    libasound2 libpulse0
```

The list has nineteen packages. It starts with build-essential, gcc and cmake, includes eight whose names begin with `libxcb`, and ends with libasound2 and libpulse0.